After a routine dependency bump, Kwame notices new entries for Claude calls in his monitoring dashboard, next to the timing records that his own wrapper already produces.

He had upgraded the AWS SDK package from Anthropic's TypeScript SDK repository (anthropic-sdk-typescript). Version 0.8.0, released on 2026-10-14, added native OpenTelemetry tracing. If an app registers a global tracer provider, the SDK creates spans (timed records of operations) with it after upgrading, and they are exported with the rest of the app's traces. Requests also get trace context headers from the global propagator.

Kwame can keep the SDK's spans and reconsider his wrapper, or he can disable the tracing. To disable it, he passes `openTelemetry: false` to the client or sets an environment variable:

```sh
export ANTHROPIC_OPEN_TELEMETRY=false
```